Anthropic verifies the identity of some developers who publish in the Claude marketplace, and plugins from those developers carry the Verified developer tier. Automations.app is one such developer. Someone browsing the Data or APIs categories will find its plugin there under the name API Connections - Automations.app, marked with that Verified tier.